# Troubleshooting tool confirmations and interrupts in Managed Agents sessions

These entries cover two event types in Managed Agents sessions (beta, Claude API): `user.tool_confirmation`, which approves or denies a pending tool execution, and `user.interrupt`, which pauses the agent and hands control back to the user.

**The client never learns which tool call needs approval.**
The client may be waiting for a `session.status_idle` event and reading ids from its `stop_reason.event_ids` field. That field can list the id, but the idle event may arrive much later or not at all. Take the id from the tool call event itself: an `agent.tool_use`, `agent.mcp_tool_use` or `agent.custom_tool_use` event whose `evaluated_permission` is `ask`. That event's id is the value for `tool_use_id` in the confirmation.

**An approval includes an explanatory note.**
The `result` field is either `"allow"` or `"deny"`, and `deny_message` is permitted only with `"deny"`. Remove the message from approvals. On denials it is optional and limited to a length of 10000.

**A listed confirmation has no `session_thread_id`.**
This is expected when the confirmation was routed to the primary thread, where the field is omitted. The server fills it in when the confirmation went to a subagent thread. `user.custom_tool_result` events follow the same rule.

**An interrupt stopped more threads than intended.**
Check whether the `user.interrupt` event has a `session_thread_id`. With the field absent, a multiagent session has every non-archived thread interrupted, and a single-agent session has its primary thread alone interrupted. With the field present, only the named thread is interrupted.

An empty `session_thread_id` thus means different things on the two events. On a confirmation it indicates routing to the primary thread. On an interrupt in a multiagent session it indicates all non-archived threads.